# Four assumptions about the advisor tool, checked

The advisor tool, now in beta, pairs an executor model that performs a task with an advisor model that supplies guidance mid-generation. Each assumption below fails for at least one model or platform.

**"A model can always advise itself."** Claude Haiku 4.5 can't: it is absent from the advisors that a Claude Haiku 4.5 executor accepts.

**"A small executor has few advisors to pick from."** Claude Haiku 4.5 accepts seventeen: `claude-mythos-5-2`, `claude-mythos-5-1`, `claude-mythos-5`, `claude-fable-5-2`, `claude-fable-5-1`, `claude-fable-5`, `claude-opus-5-6`, `claude-opus-5-5`, `claude-opus-5`, `claude-opus-4-8`, `claude-opus-4-7`, `claude-opus-4-6`, `claude-sonnet-5-6`, `claude-sonnet-5-5`, `claude-sonnet-5`, `claude-sonnet-4-6` and `claude-haiku-5-5`.

**"Whatever the Claude API supports, Claude Platform on AWS supports."** The Mythos models are the gap. The Claude API lists Claude Mythos 5.2, 5.1, 5 and Preview for the advisor feature, and AWS lists none of them. On AWS, the beta covers the Messages API and Managed Agents alike with these models: Claude Fable 5.2, Fable 5.1, Fable 5, Opus 5.6, Opus 5.5, Opus 5, Opus 4.8, Opus 4.7, Opus 4.6, Sonnet 5.6, Sonnet 5.5, Sonnet 5, Sonnet 4.6, Haiku 5.5 and Haiku 4.5.

**"Zero data retention eligibility extends to every advisor model."** The tool is eligible, but Covered Models are restricted. Claude Opus 5.6, for example, is a Covered Model, which means that it calls for 30 days of data retention unless the organization qualifies to use it with zero data retention. Being the advisor instead of the executor does not lift that restriction, and the request fails when the organization or workspace doesn't meet it.